**Signing an agent update for AWS**

To have Claude Platform on AWS accept a change to a Managed Agents agent (beta), a curl request carries an AWS Signature Version 4 signature built from a region, a service name and a key pair. The key pair is written as ID and secret joined by a colon, and the service name is `aws-external-anthropic`:

```bash
--user "$AWS_ACCESS_KEY_ID:$AWS_SECRET_ACCESS_KEY" \
--aws-sigv4 "aws:amz:$AWS_REGION:aws-external-anthropic"
```

These two options, `--user` and `--aws-sigv4`, sign the Update Agent request.